**Why a script matching `retryable=true:` needs updating**

Scripts that look for `retryable=true:` or `retryable=false:` in a self-hosted runner orchestrator's log had to be revised for Claude Code 2.1.318, released November 4, 2026. In that version `retryable=…` stopped being the last field, because `reason=…` was placed after it in the `nack session=…` line. A second line changed as well. Previously written to stderr only at the debug level, it started printing on stdout regardless of log level and carrying `reason=…` after `jti=…`; that line is `ok session=…`.